Before approving a new tool for his team, an engineering lead asks how a code search plugin gets from raw source files to results that Claude can use, and which other software it relies on.

For Lumen, Ory Corp's plugin in the Claude marketplace, the listing names three steps. First, Lumen indexes the codebase with Go AST parsing; an AST, or abstract syntax tree, represents the structure of code. Second, it creates embeddings, the numeric vectors that represent meaning, with either Ollama or LM Studio. Third, it exposes vector search to Claude through an MCP (Model Context Protocol) server.

That gives the lead his answer on outside software: the embedding step uses Ollama or LM Studio, so the team picks one of those two, and Claude reaches the search by way of the MCP server.